The term PHI (protected health information) covers any individually identifiable health information when the Claude API is used under HIPAA readiness, Anthropic's arrangement for organizations that handle such data. It typically shows up in three places. The first is message content, made up of prompts and Claude's responses. The second is attached files such as images and PDFs. The third is the file names or metadata associated with message content.